**Output format for an LLM that audits Claude eval cases individually? Free-text notes are a pain to aggregate.**

Have the auditor, which is one model call per eval case, return a structured JSON verdict:

```
{"case_id": "...", "flags": {"ambiguous": {"flagged": bool, "reason": "..."}, ...}, "overall": "ok" | "review" | "broken"}
```

`case_id` identifies the case. `flags` holds one entry per issue type, such as `ambiguous` or `gold_suspect`, and each entry has a boolean `flagged` and a `reason`. `overall` takes one of three values: `"ok"`, `"review"` or `"broken"`.

After collecting the verdicts, cluster them by flag type. Report the top issues, and attach example case IDs to each one so the eval's author can open the actual cases.